An analyst at a travel agency, Hye-jin, is asked what Anthropic sent the company during one particular month. Her first attempt downloads everything and discards most of it.

List Review Notices, `GET /v1/compliance/review/notices` in the Claude API's beta Compliance API, filters by the time a notice was sent. It has four optional date-time query parameters:

- `created_at[gt]`: after the time
- `created_at[gte]`: at or after the time, plus slightly older notices
- `created_at[lt]`: before the time
- `created_at[lte]`: at or before the time

```bash
curl -G https://api.anthropic.com/v1/compliance/review/notices \
    --data-urlencode "created_at[gte]=2026-11-01T00:00:00Z" \
    --data-urlencode "created_at[lt]=2026-12-01T00:00:00Z" \
    -H 'anthropic-version: 2026-10-21' \
    -H "Authorization: Bearer $ANTHROPIC_API_KEY"
```

Because `created_at[gte]` also returns notices from slightly before November 1, she checks each `created_at` value when the report needs an exact boundary.